# The tool-use contract on the Claude API

Tool use on the Claude API is an agreement between an application and the model, and each side has a defined job. The application declares which operations exist and what shape their inputs and outputs take. Claude reads the conversation and determines when to call an operation and how to call it.

Execution is never the model's job. Claude emits a structured request, something else performs the operation, and the result flows back into the conversation. That something else is either the developer's code or Anthropic's servers.

Engineers who have worked with classical APIs already know the pattern, because it matches any typed interface: define the schema, handle the callback, return a result. What differs is the caller. A language model picks the function, and it bases that choice on what has been said in the conversation.

For a tool that the developer defines, the contract also sets what Claude receives. It gets the schema that the developer supplied and the result that the application returned. The implementation is never sent to it.

## Three kinds of tool

The primary axis along which tools differ is where the code runs. Every tool belongs to one of three buckets, and the bucket determines what the application is responsible for.

| Bucket | Schema comes from | Code is run by |
|---|---|---|
| User-defined tools (client-executed) | The developer | The application |
| Anthropic-schema tools (client-executed) | Anthropic | The application |
| Server-executed tools | The developer only enables the tool | Anthropic |

"Client-executed" means that the application performs the operation and reports its output back. Two of the three buckets work this way, and only server-executed tools move the work to Anthropic.